**My AWS credentials aren't in the usual folder. Can Claude Desktop on 3P still use my profile with Claude Platform on AWS?**

It can. The AWS profile method (**Credential kind** set to **Cloud vendor profile**) requires **AWS profile name**, which holds the profile's name and sets the key `inferenceBedrockProfile`. Two optional fields cover other layouts. **AWS config directory** (`inferenceBedrockAwsDir`) names the folder with the AWS config and credentials files when that folder isn't `~/.aws`, which is your case. **AWS CLI path** (`inferenceBedrockAwsCliPath`) takes the absolute path of the `aws` executable.

Fill in **Workspace region** and **Workspace ID** too, since all methods need them, and add at least one model under **Models**.